**How Canto judged whether its agentic operating model was working**

When Anthropic asked Wain Kellum, CEO of the digital asset management company Canto, how he knew the company's move to agents on Claude was working, he gave an order of evidence. It "shows up in the work first, then in the numbers," he said.

The work came in two areas. In customer support, Kellum reported that Canto's agents handled half of the tickets, and that for some tickets the agents acted on their own, picking them up, generating the code, and committing it. The agents were also working on code reviews, UX (user experience), and QA (quality assurance) tasks, and Kellum credited this with increasing the company's velocity.

The numbers followed. Kellum described Canto as midstream in the effort and said it had already added 5 points of cash EBITDA (earnings before interest, taxes, depreciation, and amortization) in 2026. He expected to add meaningfully more the following year while the company continued to grow its top line, meaning its revenue. That second statement was his forecast at the time of the interview.

Measurement also appears in the advice Kellum offered other chief executives. He called the work that follows a CEO's own hands-on building cultural, and he listed three parts: changing how people work, changing each leader's view of their own job, and putting measurements in place so that progress can be tracked. He added that the work is never done.